After an update in early September 2026, Amara's web project stopped building through Claude Code. She had a deny rule to keep Claude from reading generated output, `Read(./**/build/**)`, and suddenly `npm run build` was refused whichever permission mode she chose. Searches of the form `cd … && grep` also asked for approval, even in auto mode.

The cause was a change in Claude Code 2.1.259 that applied `Read()` deny rules to the arguments of Bash commands. Claude Code 2.1.260, released on September 3, 2026, reverted that change because of these two effects.

Amara doesn't need to delete or loosen her rule. She should run `claude --version`, and if it reports 2.1.259, update Claude Code. She should also know what the revert means: in 2.1.260, `Read()` deny rules were no longer applied to Bash arguments as 2.1.259 had applied them.